Legacy ZDR is the setting of the one exception to a general rule for Claude Managed Agents memory stores. The rule is that memory stores, the beta feature giving agents memory across sessions, are not eligible for ZDR (zero data retention). The exception is self-hosted Managed Agents under Legacy ZDR. Sessions are stateful resources, and their transcripts persist until you delete them.